**Q: Our stakeholders correct the analytics bot in chat all the time, and then the feedback just scrolls away. How does Anthropic get that kind of thing back into the system?**

Anthropic's data team uses what it calls active correction harvesting, which it described in June 2026 as "the part that closes the loop" in validating its Claude-based analytics agent. A scheduled agent scans stakeholder channels every few hours for correction language, meaning phrases like "that's the wrong table." It then drafts a one-line fix to the relevant reference doc and opens a PR tagged to the domain owner. The same corrections also feed back into the offline eval set, the question and answer pairs that the team uses to look for critical gaps.